One cache write is the price of each clear of stale tool results on the Claude API, which is why a few large batches are the recommended way to clear. Even a feature built to shrink the context can add cost: in Anthropic's issue-triage measurements on an earlier model without preserved thinking, this one made no difference on the long run and added 73% on the short run. The feature is context editing.